# How to change an agent managed by `ant apply`

Once a Claude Managed Agents agent is defined in a file and synced with `ant apply` from Anthropic's `ant` CLI, the file is where changes start.

**1. Check the CLI version.** Run `ant --version` and make sure it is 2.18.0 or later. Some older releases mistake the `async_tools` field in a deployment's response for an edit and refuse a deployment that nobody touched.

**2. Edit the file.** The YAML frontmatter is the agent config, and the Markdown body is the system prompt.

```markdown
---
# agents/summarizer.md
name: Summarizer
model: claude-sonnet-5-6
tools:
  - type: agent_toolset_20260401
    default_config: {permission_policy: {type: auto}}
    configs:
      - {name: web_fetch, enabled: false}
      - {name: web_search, enabled: false}
---

You are a helpful assistant that writes concise summaries.
```

**3. Write nested values in full.** To alter or reset something inside a field, such as `default_config` or its `permission_policy`, spell out the complete value, including when you simply want the default back. Avoid `{}`, and avoid dropping the key. A dropped key carries two risks: `ant apply` can see no difference and keep the previous setting, and a different update to the agent can revert the key to its default with no sign in the plan. `metadata` is the exception, where deleting a key removes it.

**4. Preview, then apply.**

```sh
ant apply --dry-run -v agents/summarizer.md
ant apply agents/summarizer.md
```

The agent receives a new version. Anything that references it, such as a deployment containing `agent: ../agents/summarizer.md`, is updated during the same run.

This routine covers the resource types `ant apply` manages. Sessions, uploaded files and credentials are outside it and are handled with other `ant` commands or an SDK.